**Q: If I run `/code-review --comment` and the review finds nothing, does it stay silent on the pull request? I figured no issues means no comment.**

It still posts one. The `/code-review` command belongs to the code-review plugin in the anthropics/claude-plugins-official repository. Its instructions tell Claude that when no issues are found and the `--comment` argument was provided, it should post a summary comment on the pull request with `gh pr comment` and then stop. The comment has a fixed format:

```markdown
## Code review

No issues found. Checked for bugs and CLAUDE.md compliance.
```

CLAUDE.md files are the repository's guideline files, which the review checks changes against. The `--comment` flag is the condition here: without it, Claude is told to print its findings to the terminal only and post no GitHub comments.